A home-solar monitoring app exports a year of hourly panel readings and sends them to Claude Sonnet 5.6 through the Claude API, asking why output dipped in certain months. The prompt grew out of a short prototype, so the instructions and sample answers come first and the huge table is pasted at the bottom.

Once a prompt holds large documents or data-rich inputs of 20k+ tokens, Claude Platform's long context prompting advice applies, and structure matters for getting the best results. The recommended order reverses the prototype: long-form data goes near the top, and the query, instructions and examples go below it. This placement improves performance across all models.

```text
{{HOURLY_READINGS}}

Explain each dip in two sentences, in the style of this example.
<example>{{SAMPLE_ANSWER}}</example>

Why did output fall in March and October?
```